Coding and computer-use loops are the known exception to parallel tool calling on Claude Fable 5.1. Parallel tool calling means that the model places several tool calls in one response. In custom coding agents, bash-and-editor harnesses and computer use, the next independent calls often follow from the task without being spelled out in the request, and Claude Fable 5.1 might then send them one per turn. A request that names several things to fetch is different: Claude Fable 5.1 usually issues those calls together.